The `parsedOutput()` method does not deliver structured output for a streamed Claude API response in Anthropic's PHP SDK. On a message returned by `MessageAccumulator`, the class that assembles stream events into a final message, its result is `null`. The JSON is still in the message's text block, and the application converts it by hand. For a `StructuredOutputModel` class named `Person`, with `$block` as the text block:

```php
$person = Person::fromArray(json_decode($block->text, true));
```